`order_by=updated_at` with no `user_ids[]` is the recommended List chats configuration for exporting Claude Enterprise chats through the Compliance API. Leaving out `user_ids[]` includes every chat the key covers, and the sort follows last update time. A single paginated loop then picks up new chats, chats with new messages and chats deleted in claude.ai, without listing users beforehand. An optional `updated_at.gte` bound sets a start date:

```bash
curl --fail-with-body -sS -G \
  "https://api.anthropic.com/v1/compliance/apps/chats" \
  -H "x-api-key: $ANTHROPIC_COMPLIANCE_ACCESS_KEY" \
  -H "anthropic-version: 2026-10-21" \
  --data-urlencode "order_by=updated_at" \
  --data-urlencode "updated_at.gte=2025-06-01T00:00:00Z" \
  --data-urlencode "limit=100"
```